**Connecting a VNC client, remote-desktop API or xdotool to the computer toolset**

Anything that can reach a desktop may serve as the backend for the computer toolset in the Anthropic TypeScript SDK. Wrap it in a driver class whose constructor forwards a `BetaComputerToolsetOptions` value through `super(options)`, and whose tool methods receive a `BetaToolsetCallContext` plus the model's input. Both types come from the beta module `@anthropic-ai/sdk/helpers/beta/toolsets`, which also exports the class to extend, `BetaAbstractComputerToolset20260801`.

```ts
// inside: class MyDesktop extends BetaAbstractComputerToolset20260801
constructor(backend: Backend, options: BetaComputerToolsetOptions) {
  super(options);
  this.backend = backend; // your own connection to the desktop
}

protected override async left_click(ctx: BetaToolsetCallContext, input: BetaComputerLeftClickInput) {
  await this.backend.click(input.coordinate, input.text);
}
```